**Can someone decode the regex in the TypeScript `shown` helper for browser approvals?**

The helper prepares a URL or call input for display in a `confirm` prompt for Claude's beta browser toolset in the TypeScript SDK. Both values can carry page text, so they get escaped:

```typescript
const shown = (value: unknown): string =>
  JSON.stringify(value, null, 2).replace(
    /[^\n\x20-\x7e]/g,
    (match) => `\\u${match.charCodeAt(0).toString(16).padStart(4, "0")}`
  );
```

`JSON.stringify(value, null, 2)` first produces indented JSON. The pattern then matches any character that is neither a newline nor in the range `\x20` to `\x7e`, which is printable ASCII. Each match becomes a `\u` escape: its character code in hexadecimal, padded with zeros to four digits. Line breaks and ordinary ASCII text pass through untouched, and all other characters are escaped.